Dynamic workflows remain enabled in the basic self-roster setup of Claude Managed Agents (beta), where an agent delegates to copies of itself. A workflow run handles work with many pieces, such as hundreds of documents, better than a roster does. Because the feature is on, the `system` prompt should state when to start a run. One exception: an agent answering one question at a time that delegates only that question's reading to itself uses `workflows: {"type": "disabled"}` and omits the sentence, unless a question spans hundreds of documents.

```python
# Python SDK: in the multiagent block
"workflows": {"type": "enabled"}

# Sentence for the system prompt
"When a request needs dozens of sources read, start a workflow run that reads them in parallel and combines the findings."
```